**Q: How can I tell that the plan for `customer-bucket-setup-gcs.tf` is safe to approve?**

Compare the summary line. On the first `terraform apply` of this file, which builds a Google Cloud bucket for customer-owned storage in Enterprise Frontier Safeguards (beta), Terraform pauses at `Enter a value:`. Answer `yes` only if the plan shows:

```
Plan: 42 to add, 0 to change, 0 to destroy.
```

Any other plan gets a `no`. Download the file from the Claude Console again, over the old copy, and rerun both `terraform init` and `terraform apply`. Should the plan still differ after the fresh download, contact your Anthropic account team.